**Q: A shell script I'm changing in claude-for-msft-365-install quits with exit code 1 and prints nothing when I leave off an option's value. What's going on?**

That matches a failure described in the plugin's `verify` skill, which says to probe a script's argument parser. When `--flag` is passed as the final argument, `shift 2` fails, since there are not two arguments left to consume. Under `set -e`, that failure makes the script exit 1 with no output.

The skill's fix is that each flag needs this guard:

```bash
[ $# -ge 2 ]
```

It tests that at least two arguments remain. To probe the parser, run the script with each flag placed last.